**Q: What's the minimum scope list for the main Zoom MCP connector?**

Seven scopes, all on the same app. The partner-built Zoom plugin in Anthropic's knowledge-work-plugins repository gives a minimum recommendation for the main Zoom MCP connector: use a General app, configure it for user-level OAuth (each user authorizes with their own Zoom account), and include the 7 main MCP granular scopes. Scopes are the permissions a user approves when authorizing the app. They are:

```text
ai_companion:read:search
meeting:read:search
meeting:read:assets
cloud_recording:read:list_user_recordings
cloud_recording:read:content
docs:write:import
docs:read:export
```

By product area, one belongs to AI Companion, two to Meeting, two to Recording and two to Zoom Docs.